**Fill-in template: a Kubernetes pod for Claude Workload Identity Federation**

Workload Identity Federation (WIF) lets a pod authenticate to the Claude API with a projected service account token. The manifest depends on Anthropic-side resources, so create them first: open `platform.claude.com/keys/workload-identity` in the Claude Console, click **Connect workload** and pick the **Kubernetes** tile. The wizard registers the federation issuer (your cluster), creates a service account and creates the federation rule that links the two. The Admin API takes the same issuer and rule values.

```yaml
apiVersion: v1
kind: Pod
metadata:
  name: inference-worker
  namespace: inference
spec:
  serviceAccountName: inference-worker
  volumes:
    - name: anthropic-token
      projected:
        sources:
          - serviceAccountToken:
              audience: https://api.anthropic.com
              expirationSeconds: 600
              path: token
  containers:
    - name: app
      image: your-registry/inference-worker:latest
      env:
        - name: ANTHROPIC_IDENTITY_TOKEN_FILE
          value: /var/run/secrets/anthropic.com/token
        - name: ANTHROPIC_FEDERATION_RULE_ID
          value: fdrl_...
        - name: ANTHROPIC_ORGANIZATION_ID
          value: 00000000-0000-0000-0000-000000000000
        - name: ANTHROPIC_SERVICE_ACCOUNT_ID
          value: svac_...
        - name: ANTHROPIC_WORKSPACE_ID
          value: wrkspc_...
      volumeMounts:
        - name: anthropic-token
          mountPath: /var/run/secrets/anthropic.com
          readOnly: true
```

*Replace with your own values*

| Placeholder | What goes there |
|---|---|
| `fdrl_...` | ID of the federation rule |
| `00000000-0000-0000-0000-000000000000` | UUID of your Anthropic organization |
| `svac_...` | ID of the Anthropic service account |
| `wrkspc_...` | Workspace ID, required when the rule covers multiple workspaces |
| `inference-worker`, `inference` | Example pod, Kubernetes service account and namespace names |

*Keep consistent*

The token file location is the read-only `mountPath` followed by the projection's `path`, which yields `/var/run/secrets/anthropic.com/token`. Changing either part means changing `ANTHROPIC_IDENTITY_TOKEN_FILE` too. The name `anthropic-token` appears under both `volumes` and `volumeMounts` and has to agree. Two kinds of service account appear in this manifest: `serviceAccountName` names the Kubernetes one, while `ANTHROPIC_SERVICE_ACCOUNT_ID` names the Anthropic one.